Logging in to an Atlan data catalog from Claude Code happens in the browser. To start that browser-based login flow, the user enters the following in Claude Code:

```
/mcp
```

The order matters: installation comes first, this command second, and natural language requests to the catalog come afterward. These are the setup steps for the Atlan plugin listed in the Claude plugin marketplace.